Two-step verification in Claude can be skipped on browsers where a person chose to skip it, and Claude keeps a record of those browsers. The beta Admin API member sign-out for Claude Enterprise, `POST /v1/organizations/users/{user_id}/sign_out`, clears that record. The next sign-in on such a browser asks for the second step again. A 200 response doesn't confirm that the record was cleared.